Consider four teammates joining a Claude Console organization on Claude Platform, none of whom will manage users. The first handles billing details and gets `billing`. The second manages API keys and gets `developer`. The third works in Claude Code and gets `claude_code_user`. The fourth needs playground alone and gets `user`. All four can use playground. The same mapping would not carry over to a Claude Enterprise organization, whose roles are a different set that includes owners and a primary owner.